A refresh of a linked AWS account or Google Cloud project in Anthropic's Verification Portal isn't possible while verification access is missing. Verification access is what you granted in your cloud during linking: on AWS, a role named `AnthropicVerification`, and on Google Cloud, read-only access to the project's basic details and its IAM policy. If you have removed it, grant it again first, and then refresh. The account stays linked during the whole time that the access is absent.